**Claude Desktop Code tab: messages to other sessions**

A Claude Desktop Code tab session can send messages to the user's other sessions, up to a limit. Once it reaches the limit, it waits for the user to type again. Claude Code 2.1.321 raised that limit from 10 messages to 20, so the session can send twice as many before it has to wait.